A wedding-planning startup in Manchester has an agent shortlist florists and photographers, and its developer wants each search held to a fixed allowance. His first instinct is to express it in pounds.

Claude Managed Agents takes that allowance as a session budget, a spend ceiling passed as `budget=` when the session is created. The object has a fixed shape. `type` is always `"limit"`. `max_list_cost.currency` is an uppercase ISO-4217 code, and `USD` is the only supported value, so the allowance has to be stated in US dollars. `max_list_cost.amount` is in cents. With the Python SDK's beta sessions API:

```python
session = client.beta.sessions.create(
    agent=AGENT_ID,
    environment_id=ENVIRONMENT_ID,
    budget={
        "type": "limit",
        "max_list_cost": {"amount": "2500", "currency": "USD"},
    },
)
```

Here `"2500"` is $25.00, measured at public list rates.